The status update template in the incident-response skill of Anthropic's Engineering plugin opens with a header giving severity, status, impact and a last-updated timestamp. Four sections follow: Current Status, Actions Taken, Next Steps with an ETA, and a Timeline table of times and events.

```markdown
## Incident Update: [Title]
**Severity:** SEV[1-4] | **Status:** Investigating | Identified | Monitoring | Resolved
**Impact:** [Who/what is affected]
**Last Updated:** [Timestamp]

### Current Status
[What we know now]

### Actions Taken
- [Action 1]
- [Action 2]

### Next Steps
- [What's happening next and ETA]

### Timeline
| Time | Event |
|---|---|
| [HH:MM] | [Event] |
```